Jonas, a research programmer, put `"effortLevel": "xhigh"` in `~/.claude/settings.json` so that every model would reason deeply. When he switched to Sonnet 5.5, the setting appeared to do nothing.

The cause is the file he chose. In the user settings file, Claude Code ignores `effortLevel` for Opus 5.5, Sonnet 5.5, Haiku 5.5, Fable 5.2, and newer models. To set a default effort level that covers every model, the key has to be in project settings (`.claude/settings.json`), local settings (`.claude/settings.local.json`), managed settings deployed by an organization, or the settings passed with the `--settings` flag.

Jonas moves it to his repository's `.claude/settings.local.json`:

```json
{
  "effortLevel": "xhigh"
}
```

It serves as the default for models that have no saved level.